**Reviewer's checklist for an income statement draft**

Anthropic's finance plugin includes a financial-statements skill whose drafts, by its own warning, are not financial advice and should be reviewed by qualified financial professionals before use in reporting or filings. These checks follow the skill's presentation notes and its key metrics template.

**Requirements listed under ASC 220 / IAS 1**

- Every item of income and expense recognized in the period is presented.
- Operating items stand apart from non-operating items.
- Income tax expense has a separate line.
- Discontinued operations appear separately, net of tax.
- Nothing is shown as an extraordinary item, since the skill says both US GAAP and IFRS prohibit them.

**Common presentation considerations**

- Revenue is disaggregated. According to the skill, ASC 606 requires categories that depict how the nature, amount, timing and uncertainty of revenue are affected by economic factors.
- Stock-based compensation (SBC) sits within the functional expense categories of research and development (R&D), sales and marketing (S&M) and general and administrative (G&A), and total SBC is disclosed in the notes.
- Restructuring charges are either presented separately if material or included in operating expenses with note disclosure.
- Any non-GAAP measures, which are common in earnings releases, are clearly labeled and reconciled to GAAP.

**Key metrics summary**

- Six metrics are present: revenue growth, gross margin, operating margin, net margin, operating expenses (OpEx) as a percentage of revenue, and effective tax rate.
- The last five each show a current period figure, a prior period figure and the change in percentage points (pp). Revenue growth is the exception, with a single percentage in the change column.